`credentials.files` entries in Anthropic Sandbox Runtime (srt) receive, on Windows, the same DENY access control entry that `filesystem.denyRead` produces. The treatment is identical for `mode: "deny"` and `mode: "mask"`. The reason is that an ACL (access control list) cannot redirect a read, so a masked file is unreadable inside the sandbox, which matches the behaviour on macOS.